Output meant for a person and output meant for a program differ, so Anthropic's mcp-builder skill recommends that MCP tools support multiple formats for flexibility. Its Node/TypeScript guide, limited to projects already using v1 of `@modelcontextprotocol/sdk`, assigns Markdown to human readers and JSON to machines, with Markdown used when nothing is chosen. The caller picks between them through a Zod-validated field named `response_format`.

```typescript
enum ResponseFormat {
  MARKDOWN = "markdown",
  JSON = "json"
}

response_format: z.nativeEnum(ResponseFormat)
  .default(ResponseFormat.MARKDOWN)
```